**Finding which MCP server has the bad schema**

With several MCP servers connected to Claude Code, a position number such as the `N` in `tools.N` doesn't reveal which server is at fault. Two methods narrow it down. From v2.1.216 onward, a server's log may contain a line identifying a tool whose input schema the API would reject. If none of the logs has that line, turn servers off one by one. Once the culprit is known, removing or disabling it resolves the invalid tool input schema error, `JSON schema is invalid` on `tools.N.custom.input_schema`.